**Can Cowork look like it belongs to our company when staff open it?**

*We're rolling it out next month and my manager asked whether the opening screen can carry our brand.*

Yes, for the home screen. On Claude Team and Enterprise plans where members see Chat and Cowork as separate options, owners can add company branding to the Cowork home screen. The place to do it is **Organization settings**, and it's an owner who makes the change, so ask one of your organization's owners if you don't hold that role. Organizations that have **Chat and Cowork unified** turned on should follow the unified-experience setup article for their Team or Enterprise plan instead.